**Q: I'm building on Managed Agents from PHP and keep hearing about workflows, multi-agent setups and URL options for web fetching. What's the minimum SDK version for each?**

The Anthropic PHP SDK added these Managed Agents features across three releases in October 2026:

- 0.55.0 (2026-10-06) added `url_sources` to the `web_fetch` tool config.
- 0.57.0 (2026-10-09) added workflows, multiagent configuration and thread status filtering.
- 0.58.0 (2026-10-14) added `execution_identity` on agents.

Version 0.57.0 covers everything you named, and 0.58.0 or later has the full list. Note that 0.58.0 also added native OpenTelemetry tracing, which creates spans if your app registers a global tracer provider.